Where does the `file_id` in a Claude image block come from? With the Anthropic Python SDK, it is the `.id` of the object returned by a Files API upload. The script opens the image in binary mode and passes its name, the open file and its media type as a tuple to `client.files.upload`. Amazon Bedrock and Claude Models on Google Cloud (Google managed) take base64 images only, so this does not apply there.

```python
client = anthropic.Anthropic()

with open("vision-example.jpg", "rb") as f:
    file_upload = client.files.upload(file=("vision-example.jpg", f, "image/jpeg"))

message = client.messages.create(
    model="claude-opus-5-6",
    max_tokens=1024,
    messages=[
        {
            "role": "user",
            "content": [
                {
                    "type": "image",
                    "source": {"type": "file", "file_id": file_upload.id},
                },
                {"type": "text", "text": "List the objects in this photo."},
            ],
        }
    ],
)
print(message.content)
```